**A generated file turns up in the pull request**

Reviewing a colleague's branch for a parking-permit chatbot, a developer spots a new JSON file that no one typed and suggests adding it to `.gitignore`. The branch defines Claude Managed Agents resources as files and syncs them with `ant apply` from the Anthropic CLI (`ant` 2.18.0 or later).

That file is `claude-lock.json`, and it should be committed. `ant apply` writes it to record the ID of every resource it manages, and the next run uses those IDs to update the same resources instead of creating duplicates. The first run writes it in the directory where the command is run, so use the repository root.

With the lock file in place, file arguments become optional:

```sh
ant apply   # reconciles every file claude-lock.json already tracks
```